Python developers reading per-model usage from a Python Agent SDK `ResultMessage` meet camelCase keys such as `inputTokens` instead of snake_case ones. The SDK hands over the CLI's data without renaming anything. Each entry of `model_usage` offers `inputTokens`, `outputTokens`, `cacheReadInputTokens`, `cacheCreationInputTokens`, `webSearchRequests`, `contextWindow`, `maxOutputTokens` and a client-side cost estimate in `costUSD`, among other keys. The type of these entries is the `ModelUsage` TypedDict.

```python
from claude_agent_sdk.types import ModelUsage


def describe(name: str, entry: ModelUsage):
    print(name, entry["webSearchRequests"], entry["contextWindow"], entry["costUSD"])
```